Where a Microsoft Foundry deployment is hosted decides which Claude models can carry on while a slow tool call is pending. Hosting on Anthropic gives 14 models, among them Claude Opus 5.6 and versions 5, 5.1, and 5.2 of Claude Fable and Claude Mythos. Hosting on Azure drops those and leaves Claude Haiku 5.5; Claude Sonnet 5, 5.5, and 5.6; and Claude Opus 4.8, 5, and 5.5. These seven are the complete async tools list for the Messages API on Microsoft Foundry (hosted on Azure).